**How to answer tool calls in a Claude Managed Agents session with async tools**

These steps apply to a session created with `async_tools={"type": "enabled"}`, where the agent continues working while calls are open. Each tool-use event carries an `evaluated_permission` field, and its value tells your client what to do the moment the event arrives.

1. **`allow` on an `agent.custom_tool_use` event.** A custom tool is one that your own code runs. Start it right away.
2. **`ask` on any tool-use event.** Decide whether to allow or deny the call, and send a confirmation. If you allowed a custom tool call, hold off on running it until the server echoes your confirmation back, and start the tool then.
3. **`deny`.** Do not run the call.

In the Python SDK, with `call` being the tool-use event, an approval looks like this:

```python
client.beta.sessions.events.send(
    session.id,
    events=[{"type": "user.tool_confirmation", "tool_use_id": call.id, "result": "allow"}],
)
```

You do not need an idle session to reply. Answers are accepted while the session is `running`, and the order is up to you. Avoid collecting calls into a batch before you respond: the server can hold back a call until you have answered others, so the call you are waiting for may depend on the reply you are withholding.

If a tool is slow, hand it to a background task and return to reading the stream, so that the next event is handled when it arrives. Several calls can then be running at once, which means any state your tools share needs guarding.